# The shape of a List Sessions response (Managed Agents on Amazon Bedrock)

When the beta List Sessions endpoint for Managed Agents on Amazon Bedrock succeeds with status 200, the body is a JSON object with three top-level keys. The `data` key holds an array of sessions. The keys `next_page` and `prev_page` hold pagination cursors, which are opaque strings that begin with `page_`. A cursor is null or omitted when no page exists in that direction.

Every element of `data` carries twelve fields. They fall into four groups:

- **Identity:** `id`, `type`, `title` and `resource_arn`. The `type` is always `"session"`, and the `id` begins with `sesn_`, as in `sesn_011CZkZAtmR3yMPDzynEDxu7`.
- **Origin:** `agent` and `created_by_me`.
- **Lifecycle:** `status`, `created_at`, `updated_at` and `archived_at`.
- **Attachments and consumption:** `resources` and `usage`.

The `agent` object is a short reference with two members, the agent's `id` and its `version`:

```json
"agent": {
  "id": "agent_011CZkYpogX7uDKUyvBTophP",
  "version": 1
}
```

Reading the session's own copy of the agent requires retrieving that session.

The example session in the Claude API reference shows how the lifecycle fields look in practice. Its `status` is `"idle"`, one of four possible values along with `"rescheduling"`, `"running"` and `"terminated"`. Both `created_at` and `updated_at` are date-time strings, here `"2026-03-15T10:00:00Z"`. Two fields are `null`. A null `archived_at` means that the session has not been archived. A null `resource_arn` means that the session was created without an ARN; when present, that value is the ARN of the session itself, not of an IAM role.